**CMEK prerequisites on the Claude side**

Customer-managed encryption keys (CMEK) with Google Cloud KMS depend on three organization-level conditions in Claude. First, CMEK itself is turned on for the organization. Second, the Compliance API is on. Third, Anthropic has approved the organization for Access Transparency. These conditions hold for Claude Platform, Claude Enterprise, and Claude Models on Google Cloud (Anthropic managed), and they are met before setup begins.